Good news reached Camille, a commercial rep: the manager who pushed for her product last year has a new employer. She is ready to start an outreach series until she sees that a colleague is already negotiating a deal with that company. The watchlist skill in the partner-built Common Room plugin (anthropics/knowledge-work-plugins) covers this case. When a champion's new company is in Common Room, the skill checks its owner, segments, customer status and any open opportunity. If the champion moved to a customer, or to an account with an open opportunity, the next step is to tell the owner, with "no sequence without them". So the report Camille receives points her to the colleague who owns the account. The champion-moved sequence is the next step for a different case, a Strong-fit company that is not a customer.